**How many web searches Claude Code allows by default**

One thousand calls became the default ceiling for WebSearch in Claude Code 2.1.359 (January 5, 2027). Before that release the default was 200 calls, so the change raised it fivefold. Anyone who wants a number other than 1,000 can choose it with a variable whose name is `CLAUDE_CODE_MAX_WEB_SEARCHES_PER_SESSION`.